The Analytics API for Claude Enterprise provides engagement, adoption and cost data, and only the Primary Owner can turn it on and create its key. The Usage and Cost Analytics API provides token usage and cost, by model and other dimensions. The Spend Limits API handles individual spend limits and spend limit increase requests. OpenTelemetry streams Claude Cowork events into the observability tools an organization already uses.